**Q: Which request headers does my LLM gateway have to pass upstream for Claude Code?**

Forward `anthropic-version` and `anthropic-beta` to the upstream provider unchanged. Three more depend on your setup:

- `anthropic-workspace-id`, when the upstream is the Claude Platform on AWS.
- `Authorization`, when your gateway authenticates to Anthropic with the developer's claude.ai login instead of a key of its own.
- `X-Amzn-Bedrock-*` headers, such as the Guardrail headers, when the upstream is the Amazon Bedrock Invoke API.

Each of these should reach the provider exactly as Claude Code sent it. As an example, a gateway in front of the Claude Platform on AWS that uses its own credential forwards `anthropic-version`, `anthropic-beta`, and `anthropic-workspace-id`.